A grouped SQL query needs every selected column that is not aggregated to be listed in GROUP BY. A query that selects `u.user_id` and `u.plan_type` next to aggregates such as `SUM(e.revenue)` therefore ends with:

```sql
GROUP BY u.user_id, u.plan_type
```

BigQuery is noted as an exception, because it permits grouping by alias. Both the rule and the exception are stated in the `sql-queries` skill, which guides Claude's SQL debugging in the Data Analyst plugin from anthropics/knowledge-work-plugins.